A regional manager for a hotel group is opening a new support desk and needs its regular opening times set up in Zoom, a summer adjustment made to an existing desk's times, and an obsolete schedule removed.

These schedules are business hours, part of the Operating Hours tag in the Zoom Contact Center API. The Zoom plugin's reference in Anthropic's knowledge-work-plugins repository lists five operations for managing them:

```
GET    /contact_center/business_hours                    listBusinessHours
POST   /contact_center/business_hours                    businessHourCreate
GET    /contact_center/business_hours/{businessHourId}   getABusinessHour
PATCH  /contact_center/business_hours/{businessHourId}   businessHourUpdate
DELETE /contact_center/business_hours/{businessHourId}   businessHourDelete
```

Her integrator uses POST for the new desk, PATCH with the existing `{businessHourId}` for the summer change, and DELETE for the old schedule, all under `https://api.zoom.us/v2`.